An executive about to approve an acquisition on the strength of an analysis from Claude should have the key figures validated first, however carefully the prompt was written. Factually wrong or context-inconsistent statements, known as hallucinations, remain possible after every recommended safeguard has been applied. The techniques for minimizing hallucinations lower their frequency significantly but do not eliminate them entirely, so critical information always needs validation, and high-stakes decisions need it most of all.